Revoking an identity in Claude Tag ends Claude's access everywhere that identity was used. This follows from agent identity, the access model in which Claude works through distinct identities with admin-configured accounts and does not use individual people's accounts. Anthropic says that managing access this way takes much less effort than auditing individual agent actions across dozens of user accounts.